**Q: 129 or 94? I see both numbers for Anthropic's study on how people check Claude's work.**

Both are correct, and they count different things. For the September 2026 Anthropic Education Report "How people check Claude's work", 129 Claude Academy participants started an interview with Anthropic Interviewer, a qualitative interviewer powered by Claude. Of those 129, a total of 94 completed the interview in full, which included its survey module. Use 129 when you mean everyone who began an interview, and 94 when you mean those who finished the whole thing. Either way, the sample skewed experienced and technical, and the report made no prevalence claims about AI users beyond it.